# Briefing: What Claude Cookbooks Contains and How It Grows

**What it is.** The GitHub repository anthropics/claude-cookbooks, known as Claude Cookbooks, gathers Jupyter notebooks and Python examples that show how to build with the Claude API.

**How it is laid out.** The repository's CLAUDE.md file lists ten directories. Core Claude capabilities, such as RAG and classification, are in `capabilities/`. Model evaluation patterns and benchmarks are in `evals/`, and advanced skill-based notebooks are in `skills/`. The `tool_use/` directory holds tool use and integration patterns, `multimodal/` covers vision and image processing, and `extended_thinking/` covers extended reasoning patterns. Batch processing, caching and utilities go in `misc/`, while `third_party/` has the Pinecone, Voyage and LlamaIndex integrations. Validation scripts are stored in `scripts/`, and `.claude/` contains Claude Code commands and skills.

**Review commands.** Three slash commands are available both in Claude Code and in CI:

- `/notebook-review` reviews notebook quality.
- `/model-check` validates Claude model references.
- `/link-review` checks links in changed files.

**How a cookbook is added.** The process has four steps. The contributor first creates the notebook in the appropriate directory. Next comes an entry in `registry.yaml`, which gives the title, description, path, authors and categories. The third step applies only to new contributors, who add their author info to `authors.yaml`. Last, the contributor runs the quality checks and submits a pull request (PR).